Unattended automation, for instance a pipeline that sends organization invites through Anthropic's Admin API, shouldn't log in interactively. One manual step comes first: a person opens the Claude Console and creates the rule that the pipeline will use. From then on the SDK client is built without arguments, and the SDK or `ant` CLI handles the token exchange and the refresh ahead of expiry, guided by the federation environment variables. The mechanism is workload identity federation, through a federation rule with `oauth_scope: org:admin` targeting a service account whose `organization_role` is `admin`.